Message threads on the Claude API, which let each call after the first carry only its new messages, clash with techniques that send one call twice. A hedged request is one such technique and a client retry is another. Developers who adopt threads should list any duplicate-sending behavior in their application and check it against the thread's field rules and unsupported features.